`allowManagedPermissionRulesOnly` and `allowManagedHooksOnly` are managed-only keys in Claude Code: they are read only from a managed source, the settings an organization deploys, and have no effect in user or project settings files. The first limits which permission rules from developers' settings apply. The second, when `true`, restricts which hooks run. For other keys, the Scope column in the Claude Code settings reference index states whether a key is managed-only.

```json
{
  "allowManagedPermissionRulesOnly": true,
  "allowManagedHooksOnly": true
}
```